**Giving staff Claude inside Word without a Claude account for each person**

Some organizations already send their AI traffic through Amazon Bedrock, Google Cloud Vertex AI, Microsoft Foundry, or an LLM gateway, and want Claude available in Microsoft Word without creating separate Claude accounts. Their admin can do this by deploying the Claude for Word add-in against that platform. The option depends on traffic being routed through one of those four paths. The standard install differs: there, each person opens Word, activates the add-in, and signs in with a Claude account.